"Keep the workflow block or drop it?" is how a developer frames the choice for a Claude-powered firmware-refactoring agent. The block contains two rules: write a plan file, and produce a fixed reasoning preamble before acting.

The block should be split before any verdict, because a single Claude prompt can hold both live and ignored instructions. The tool is an engagement census: count each instruction's artifacts in existing transcripts, minus the marker's occurrences in the prompt itself.

One measured case shows how mixed the result can be. A plan-file instruction was engaged in 17 of 20 runs, while a forced-reasoning ritual counted zero everywhere.

The developer therefore keeps a separate tally for each rule. A rule near zero is dead weight, nearly free while cached, and removing it saves nothing. An engaged rule is driving real actions. The agent's own transcripts decide which rule is which.